Read, Edit, and Write are built-in Claude Code tools that let Claude read and change files without a shell command. Because Claude Code runs these tools itself, Bash sandboxing, which limits Claude's shell commands at the operating system level, has no effect on them. Which files they can read or change is decided by your permission rules and your permission mode. The situation differs when Claude modifies a file through a shell command such as `sed`: that command runs in the sandbox by default.